**My Claude Code review prompt ends with "skip style". Wouldn't I get a more thorough review if I deleted that and fixed everything it reports?**

You'd get more findings, but acting on all of them makes the code worse. A reviewer told to look for problems never comes back empty-handed. If you then address each item, the codebase picks up extra abstraction layers and tests covering situations that can't occur.

Keep the instruction in the prompt you give Claude Code, and pair it with a statement of what you do care about. For example:

```text
use a subagent to review the rate limiter diff against SPEC.md, check every requirement is implemented and the listed edge cases have tests, report gaps that affect correctness and skip style
```